**Two of us disagree in code review: software or HSM protection for the Google Cloud key behind Claude's encryption. What does Anthropic advise?**

Anthropic strongly recommends HSM protection for a Google Cloud KMS key used as a Claude customer-managed encryption key (CMEK). To get it, include this flag in `gcloud kms keys create`:

```bash
--protection-level=hsm
```

In the Google Cloud console, the same choice is **Protection level:** HSM on the **Create key** page.

Software protection remains available, and you get it by omitting the flag. That makes the flag worth checking in your review, since a create command without `--protection-level=hsm` produces a software-protected key whether or not the author meant it to.